**Minutes now or a wasted pass later**

A newly written eval runner may connect the Claude app, the inputs and the grader incorrectly, and a full paid pass through faulty wiring wastes its cost. Most such bugs can be found in minutes, ahead of the first paid call, by working through the audit checklist for evals in the Claude API skill. The resulting report is kept short and leads with the most serious problem.